Late on a Friday, an exploit developer named Kwame needs a service login for a new test pipeline. At a previous employer, any engineer could create one, invite a colleague, or raise a teammate's role without asking. His current company works under Red Team Access in Anthropic's Cyber Verification Program.

The program's security requirements reserve those actions for specific people. Under Red Team Access, and equally under Specialized Access, only named administrators may add members, change roles, or create workload identities or credentials on the Granted Workspace, the workspace to which the grant applies. A workload identity is the identity a service uses in place of a person's account. Kwame is an Approved User but not a named administrator, so he asks one of those administrators to create the identity for his pipeline.